**When a task involves more than one kind of thinking**

A social studies task may span categories of disciplinary thinking, for example geographic reasoning and civic argument together. In that case the primary scaffold should address the harder lift for students working below proficiency level. The broader principle is that thinking type, not grade level, determines which main support a task gets. Claude receives both instructions from the social studies reference file of Anthropic's `k12-lesson-differentiation` skill.